If a Claude Managed Agents session (beta) runs at its model's default effort level even though the agent specifies another level, a per-session model override can explain it. Overriding the model replaces the whole object, dropping the agent's effort setting. Choose a level the model supports, since unsupported ones are rejected with a 400 error, and place it in `effort` within the `model` object of `agent_with_overrides`.